**When a group can still use a model meant to be off**

A group whose permission policy has its own connection can keep using a model in Claude Desktop 3P if no organization-wide entry matches that model's ID. Administrators should compare every model to be blocked in such a policy against the entries in the Enterprise Admin Console. Those entries bind the group despite its separate connection, and its policy may turn additional models off but never delete an entry. The organization-wide list in question is **Disabled models**.